# When the typed value is missing: guard clauses in four Claude SDKs

JSON outputs, one of the two structured outputs features of the Claude API, make Claude reply with JSON that follows a schema. In rare cases a response might not match the schema, so code that reads the parsed object needs a guard. The C#, PHP, Java and Go SDKs each put that guard in a different spot. The fragments below assume a `ContactInfo` type and a request to Claude Opus 5.6.

In C#, a `Create<T>()` call turns each text block back into `T`. The query takes the first parsed value, and the pattern `is { } contact` skips the branch when there is none:

```csharp
if (response.Content.Select(block => block.Parsed()).OfType<ContactInfo>().FirstOrDefault() is { } contact)
{
    Console.WriteLine(contact);
}
```

PHP reports a parsing failure through the return value. Instead of the model instance, `parsedOutput()` yields `null` or an error array, so the type is narrowed before any field is touched:

```php
$contact = $message->parsedOutput();
if ($contact instanceof ContactInfo) {
    var_dump($contact);
}
```

Java reaches the object by walking the content blocks of a `StructuredMessage<ContactInfo>`. The chain ends in `orElseThrow()`, which throws when no text block is found, and then `.text()`, which returns the typed object:

```java
ContactInfo contact = response.content().stream()
    .flatMap(block -> block.text().stream())
    .findFirst().orElseThrow().text();
```

Go's struct-as-schema feature, which is in beta, fills a variable whose pointer was passed as `Schema: &contact`. The returned message can be thrown away, which leaves `err` as the value to test:

```go
_, err := client.Beta.Messages.New(context.Background(), params)
if err != nil {
	panic(err)
}
```

Here `params` is an `anthropic.BetaMessageNewParams` value, and `contact` is read only after the check.